**Making a skill load in a Claude Tag channel**

A skill can load in a Claude Tag channel by way of the repository that is used there. The condition is that the skill is committed to that repository. A team that keeps a review checklist in `.claude/skills/review/SKILL.md` and commits it gets that skill loaded when the repository is used in the channel. Claude Code calls skills shared this way, through a committed `.claude/skills/` directory, project skills.